The tie between an Amazon S3 bucket and an Anthropic organization forms at first use in Enterprise Frontier Safeguards (EFS, beta) customer-owned storage. It covers the bucket, its name, its key, and its roles. First use means selecting the bucket for a workspace and saving, or creating a workspace with the bucket, and in the API it means the first attach request that succeeds. Treat the tie as permanent, and don't plan on another Anthropic organization using any of those four items for customer-owned storage.